Reading a batch's metadata and reading its results are separate routes on Claude Platform on AWS, yet the same IAM action authorizes them. An administrator who wants to block both reads needs to deny just that action. Anyone who denies it in order to hide results will cut off the metadata read too. The shared action name is:

```text
aws-external-anthropic:GetBatchInference
```